**Tools in the Vendr Software Pricing Tools plugin**

The Vendr Software Pricing Tools listing in the Claude marketplace names three Model Context Protocol (MCP) tools:

- `searchCompaniesAndProducts`
- `getCustomPriceEstimate`
- `getNegotiationInsights`

These three appear under the listing's "Tools" heading, in that order. The same page says the plugin provides Vendr software pricing insights, covering price estimates, company information and product catalog data.